A scheduled task that has to run while the laptop is shut and none of the member's devices are online calls for running Claude Cowork in the cloud. The same choice lets work carry on across desktop, web, and mobile, because the task lives on Anthropic's infrastructure and not on the member's computer. On Team and Enterprise plans, these are called sessions in the cloud.